Get Connector (`GET /v1/organizations/connectors/{connector_id}`) on the Claude API returns `404` when the requested connector is one the organization has removed. The same status code is returned when the required header `anthropic-beta: ce-connectors-2026-09-16` is missing. A Connector is a remote MCP server added by the organization. This endpoint is in beta within the Connectors API, which only Claude Enterprise organizations can use; it is unavailable to Claude Platform (Claude Console) organizations and to those with HIPAA readiness enabled.